**Q: How can I check what Claude is currently set to do in my Slack channel, and whether it saved what I told it about replying?**

Those are two separate checks in Claude Tag. For the reply setting, open the channel's Configure page from the **Configure** link in the footer of any Claude reply there. Look at **How Claude participates**, which shows an option such as **Respond automatically** or **Only when @-mentioned**. For an instruction that Claude saved, ask it in the channel:

```text
@Claude what do you remember about responding in this channel?
```

Each channel has its own copy of **How Claude participates**, so check the setting in the channel you care about.